Help for government agencies putting Claude into use was something Anthropic said it would offer through an implementation program, which it expected to follow in the coming weeks. Anthropic made that statement on October 27, 2026, when it announced its new agreement with the General Services Administration (GSA), the deal that gave agencies 40% off Claude.